A developer of a podcast player needs to see what happens when the listener locks the phone, leaves for the Home screen, changes the volume, or turns the phone sideways. The simulated iPhone in Claude Code Desktop has no physical buttons to press.

The iOS Simulator pane, a public beta on macOS that shows the simulated device next to the conversation, handles hardware buttons on an iPhone or iPad with the same shortcuts as Apple's Simulator app:

* **Cmd+Shift+H** presses Home
* **Cmd+L** locks the device
* **Cmd+Up Arrow** and **Cmd+Down Arrow** control the volume

For orientation, the pane's rotate button or **Cmd+Right Arrow** turns the device a quarter turn clockwise. He can use all of these while Claude works or between tasks, waiting whenever the **Claude is using this device** badge shows that Claude is driving.